A business case and a dated mutual close plan can be drafted by Claude as the second stage of reviewing a deal, along with completed qualification fields and missing stakeholders added as contact roles. That stage happens when the seller asks Claude to continue, and the results reach the opportunity record after approval. The first stage is a score against the team's own methodology, weighing qualification gaps, unmet stakeholders, and risks to the close date. Both stages are part of Salesforce in Claude, Anthropic's plugin.